**Two rejection messages, one guarantee**

Error-handling code that looks only for the phrase "would be downsized to" misses a second case in the Claude Messages API. When the API cannot work out an image's width and height, it refuses the image and says the source dimensions could not be determined. Both rejections serve the same rule: such an image never arrives at the model in resized form. The rule covers every image block whose `transformations` field sets `oversized_image` to `"error"`.